Who decides how much Claude thinks is what separates the two thinking mechanisms of the Claude Messages API. In one, the developer supplies a token target. That is legacy manual extended thinking, written `thinking: {"type": "enabled", "budget_tokens": N}`, and it fails with a 400 error on any Claude 4.7 or later model. In the other, Claude makes the decision itself, both about whether to think and about the amount. That is adaptive thinking, written `thinking: {"type": "adaptive"}`. A developer facing a very hard task on Claude Opus 4.7 or a newer model therefore picks adaptive thinking.